The education team at a zoo wants Claude costs for its two projects only. The Java developer knows what the projects are called but has no identifiers to send.

Report rows supply them. In the Usage and Cost Analytics API (project reporting is in beta under the header `analytics-usage-cost-2026-08-24`), this grouping returns one row for each project:

```
group_by[]=claude_project_id
```

Each row's `claude_project_id` holds the ID. Java names that field `claudeProjectId`, PHP `claudeProjectID`, and C# and Go `ClaudeProjectID`. The developer passes the chosen IDs to the project filter, which is `claudeProjectIds` in Java and takes this form in a URL:

```
claude_project_ids[]=claude_proj_...
```

One case needs more than one entry per project. If a project has been upgraded, the filter needs an entry for each of that project's IDs.